**What muting PR Steward does**

Muting PR Steward reduces its comments while it keeps working. PR Steward is the Claude Code agent that pushes fixes on GitHub pull requests you open. Once muted, it skips most comments that only report progress, such as its first comment and the one it posts after the pull request merges. It still replies in review threads, answers questions, and comments when something needs your attention.